"Async tools" on the Claude Messages API names a conversation pattern: the application answers a slow tool call with a `tool_result` whose `status` is `"running"` and sends the real result later. Despite the shared word, the feature has no connection to async functions in application code. Python's `@beta_async_tool` and `AsyncAnthropic` belong to that other meaning and are unrelated to it.